Someone who wants the GitHub App installed from Claude Code but has no need for a GitHub Actions workflow has been able to stop after the app since release 2.1.187, dated June 23, 2026. That release let the workflow and secret steps be skipped, turning the GitHub Actions setup into an optional part of the `/install-github-app` command.